Reading an account's fax logs in Zoom Phone, or the details of a fax log, is tied to two granular OAuth scopes: `phone:read:list_fax_log:admin` and `phone:read:list_fax_log:master`. Neither endpoint shows a version without a suffix. An extension's fax logs differ, according to the `oauth` skill of the Zoom plugin for Claude (anthropics/knowledge-work-plugins): "Get extension's fax logs" lists those same two scopes and also the plain `phone:read:list_fax_log`.